**Q: I'm writing a module that loops over the vault list from Anthropic's Terraform provider. Which fields can I reference on each vault?**

Each entry in the `items` list of the `anthropic_beta_vaults` data source has six attributes: `id`, `display_name`, `metadata`, `created_at`, `updated_at` and `archived_at`. All six are read-only, so you can reference them in expressions but you don't set them. `metadata` is a Map of String, and the other five are strings.

```hcl
data "anthropic_beta_vaults" "all" {}

output "vault_names_by_id" {
  value = { for v in data.anthropic_beta_vaults.all.items : v.id => v.display_name }
}
```

The Anthropic Terraform provider (`anthropics/anthropic`) is in public beta, so breaking changes may require updates to a module like yours.